**Check the Gemfile in Ruby, include Guzzle in PHP**

Getting the current Anthropic SDK in place for OpenTelemetry spans takes one decision in Ruby and one companion package in PHP. A Ruby developer opens the `Gemfile` first and picks accordingly:

```bash
# gem not listed yet
bundle add anthropic
# gem already listed
bundle update anthropic
```

A PHP developer installs version 7 of Guzzle at the same time as the SDK, which gives the command `composer require "anthropic-ai/sdk" "guzzlehttp/guzzle:^7"`.